An application that tags customer comments with a Claude Sonnet model and needs the tags as schema-matching JSON has four choices on Claude Platform: `claude-sonnet-5-6`, `claude-sonnet-5-5`, `claude-sonnet-5` and `claude-sonnet-4-6`. If it uses Claude Haiku instead, the choices are `claude-haiku-4-5-20251001` and `claude-haiku-5-5`. All six are supported by structured outputs, under which the reply follows the JSON schema that the request carries.